**Q: The Base44 plugin has a "Verified" label in the Claude plugin marketplace. Am I right that this is about Anthropic confirming who the developer is?**

Yes. The Base44 plugin's listing on claude.com shows "Verified" as its developer tier, and the marketplace defines that tier by identity: "Verified plugins come from developers whose identity Anthropic has verified." For Base44, the label therefore means that Anthropic has verified the identity of the developer behind the plugin. The plugin carrying this label is the one for building and deploying Base44 full-stack apps, with skills for CLI project management and JavaScript/TypeScript SDK development.